**We run two MCP tunnels, staging and production. Production setup says `Tunnel not found`, yet the ID in our config looks right. Could we have crossed something?**

Quite possibly the tokens. For a 404 with `Tunnel not found` on a Claude Enterprise MCP tunnel, compare your tunnel ID with the one on the tunnel's page in claude.ai. If the IDs differ, correct yours and rerun setup. If they match, the setup token belongs to another tunnel, so run setup with a new token.

A 404 with any other message points elsewhere. Use images that passed release verification, and check that any forward proxy passes the `anthropic-beta` header.